**Tool groups in the Scalable Capital plugin for Claude, compared**

The Claude marketplace listing for the Scalable Capital plugin, which connects Claude to Scalable Capital, names its tools one by one. Sorted by subject, those tools fall into five groups.

| Subject | Listed tools |
|---|---|
| Portfolio and account | `get_account_profile`, `get_portfolio_overview`, `get_portfolio_holdings`, `get_portfolio_cash_breakdown`, `get_wealth_overview`, `get_transaction_details`, `list_accessible_portfolios` |
| Securities and market watching | `get_security_quote`, `get_security_chart`, `get_security_news`, `add_watchlist_item`, `create_price_alert` |
| Orders | `cancel_order`, `get_trade_request_status`, `list_order_venues` |
| Portfolio groups | `create_portfolio_group`, `add_portfolio_group_holdings`, `get_portfolio_group`, `list_portfolio_groups` |
| Savings | `get_overnight_summary`, `list_overnight_transactions`, `get_fixed_term_account`, `list_fixed_term_accounts`, `get_savings_plan_config` |

The groups differ in the verbs that open their tool names. All seven portfolio and account tools begin with `get_` or `list_`, and so do all five savings tools. The other three groups mix those prefixes with `add_`, `create_` or `cancel_`.

Among the securities tools, the three named for a quote, a chart and news use `get_`, while the watchlist tool uses `add_` and the price alert tool uses `create_`. The portfolio group tools split evenly, with `create_portfolio_group` and `add_portfolio_group_holdings` on one side and `get_portfolio_group` and `list_portfolio_groups` on the other. In the order group, `cancel_order` is the one name of the three that begins with neither `get_` nor `list_`.

Within savings, two tools carry "overnight" in their names, two carry "fixed_term", and one refers to savings plans.